The Zoom Campaign SDK, delivered as `zcc-sdk.js`, is the second layer in the Zoom Virtual Agent architecture that the virtual-agent skill of the Zoom plugin for Claude describes. Above it sits the host app, which can be a web or a mobile app. Below it comes campaign or entry routing, and after routing comes bot conversation state. The Zoom plugin is a partner-built plugin in the anthropics/knowledge-work-plugins repository.